Running terminal commands, managing processes, and performing operations on files are the three jobs that one entry in the Claude plugin marketplace on claude.com is described as covering. The entry delivers these capabilities as an MCP (Model Context Protocol) server packaged as a plugin. Someone browsing the marketplace for that combination of command-line, process, and file work will find it under the name Desktop Commander.